`installedUpdateEnforcementEnabled`, `updateViaUpdatesHost`, `disableWslSessions`, `claudeCodeProcessWrapperEnabled`, `builtinBrowserClientCertificateHosts`, `remoteFileDownloads`, `organizationAnnouncement`, `deploymentLogo`, `disableConfigDeprecationWarnings` and `sshHostProgramsPreinstalled` are app-behavior keys with no related keys. In Claude Desktop 18.19841.0 or later, a managed profile that sets one of them makes the app take that key from the profile alone, ignoring other sources, but it doesn't do so for any other key.